**I'm on call and the tunnel client for our MCP tunnel in Claude Enterprise just started logging `authentication service unavailable`, along with some `HTTP 503 Service Unavailable` lines. "Authentication" makes me think I should rotate the connect token. Should I wake up an Owner?**

Let the Owner sleep. Both messages call for the same response: wait while the tunnel client retries. Despite the word "authentication", issuing a new token does nothing for either one.

The advice differs slightly when a 503 shows up in the setup component's log. There you run setup again later, keeping the same token. In the tunnel client's log, the retry is the client's job.